**Entry point, in the context of an eval runner**

An application's entry point is the code through which production requests enter it. The runner, meaning the script that feeds each test input to a Claude-powered app during an eval, has to call that same code. Writing a fresh Claude call inside the eval script produces a second implementation, and nothing signals when the copy and production come apart. From then on the eval measures the wrong thing: its scores belong to the copy, not to the app that users actually reach.